The advisor tool, released in beta on the Claude Platform on April 9, 2026, is declared as an entry in the `tools` array of a Messages API request. The request's own `model` is the executor that runs the task, and the `model` inside the tool entry is the advisor it consults. Anthropic's example uses `claude-sonnet-4-6` as executor and `claude-opus-4-6` as advisor:

```python
response = client.messages.create(
    model="claude-sonnet-4-6",  # executor
    tools=[
        {
            "type": "advisor_20260301",
            "name": "advisor",
            "model": "claude-opus-4-6",
            "max_uses": 3,
        },
        # ... your other tools
    ],
    messages=[...]
)
```